The `add-registry` command in the Claude Cookbooks repository (anthropics/claude-cookbooks) tells Claude where a new entry belongs in `registry.yaml`. The instruction reads: "Maintain alphabetical ordering by path within the file, or append to the end if unclear". The `path` it refers to is the entry field holding the notebook's location relative to the repository root.